A risk officer at a regional lender has been asked whether the company should let AI models near its core systems. He wonders what a bigger bank did to get ready.

Andrew Baker, Group CIO at the South African bank Capitec, summed up his bank's preparation in Anthropic's customer story on Capitec: "We engineered all of Capitec's backbone to be AI tolerant." The story explains what that work involved. Capitec's rebuild on Amazon Web Services had separated systems that write data from systems that read it. At present, the story says, no model can reach a system that writes data. Claude queries read replicas instead, and every query passes through a proxy that Capitec built and open-sourced, which estimates the cost and rejects anything too expensive. This set-up protects 600 Amazon Aurora PostgreSQL databases, and Baker said the bank has never had an AI-caused incident to date.